A data engineer at a camping-gear rental site is building an S3 event feed and needs to route each new object by prefix, ignoring noise from automated checks.

In an Enterprise Frontier Safeguards (EFS) Amazon S3 bucket on Claude Platform, the layout is:

- Transcripts: `transcripts/`
- Review files: `review-cases/`, `review-responses/`, `review-summaries/`, `review-notices/`
- Retained data: folders at the top of the bucket, with each grant and rule holding under `safeguards-data/` too

The short-lived objects come from "Test setup" in the Claude Console and from later checks. They write, read and delete one small test object under `verify/` or `safeguards-data/verify/`. The check for transcripts writes and deletes one under `transcripts/test-setup/`, so a feed watching `transcripts/` should filter that prefix out.

These checks also read the bucket's configuration and try the roles. Some of those tries are meant to be refused.